A newly hired IT specialist at an architecture practice is assigned a ticket: link the company's Claude setup to the security product the practice already pays for. She has confirmed that the vendor is a supported partner but does not know where the instructions are.

Anthropic's announcement of May 21, 2026 directs Claude customers in her position to two resources. To connect a Claude instance to a supported partner platform, they should visit the Help Center and review the Compliance API documentation for Claude Enterprise and the Claude Platform. The documentation is relevant because the partner integrations are powered by the Claude Compliance API, which gives security and compliance teams programmatic access to conversation content and activity events. Anthropic says that once the instance is connected and configured, the data flows into the organization's existing dashboards and alerting workflows.